An operations lead named Hannah sketches what her team needs from Claude in Cowork: a written procedure for handling shipments, access to an outside tracking service, a specialist helper for subtasks, and a script that runs at a set moment in each session. She wonders whether these are four separate projects.

One Cowork plugin can hold all four, because a plugin can contain any combination of these components:

- **Skills** are reusable instructions that teach Claude a workflow, which fits the procedure.
- **Connectors** are MCP servers that give Claude access to an external service, which fits the tracking service.
- **Agents** are specialized subagents Claude can delegate to, which fits the helper.
- **Hooks** are scripts that run at defined points in a session.

After installing the plugin, Hannah opens it to see what it provides. Skills and agents appear as tabs, while connectors and hooks have their own pages.